A new hire on a podcast-transcript search product asks her manager to invite her to the dashboard for the team's Claude Platform on AWS account. The manager can't find any invitation button.

No invitation is needed, because Claude Console access on Claude Platform on AWS is federated through AWS IAM. She signs in this way:

1. She assumes an IAM role that has the `aws-external-anthropic:AssumeConsole` permission.
2. In the AWS Console, she opens the Claude Platform on AWS page.
3. She picks **Admin** or **Developer**, the two Claude Console roles, and clicks **Sign in**.

The AWS Console then issues a JWT and redirects her to `platform.claude.com`. Her Claude Console user is provisioned just-in-time the first time she signs in. The manager's task is to make sure she can assume a role holding that permission.